A value an operator sets can be replaced without notice in two ways. Code that loads the configuration may use one option's value to overwrite a different option, which is termed a normalization override. Alternatively, two sources may both write the same internal variable and one takes effect silently, which is termed a precedence override. Claude looks for both while running the Configuration Interaction Audit in the Claude Security plugin for Claude Code.